`url` is the string field of a `UserProfileActionURL` object that holds the link to give to the person who takes the action. The Claude API returns this object from the Create Action URL endpoint. Anyone who holds the link can open it until the time in the object's `expires_at` field. A sample value:

```json
"url": "https://platform.claude.com/user-profiles/enrollment/M3J0bGJxZ2ppMnptbnB1"
```